**Connections in Claude Tag**

A connection in Claude Tag (Claude in Slack) is a tool that an admin has linked for a channel. Every connection adds a category of work. GitHub, for example, adds fixing bugs, opening pull requests and following CI. To list the connections that a channel has, ask in that channel:

```
@Claude what can you access from this channel?
```

If the work depends on a connection that is not there, an admin can add it.